# Handoff memo: moving our threaded Claude agent to another platform

You are taking over the port of our log-analysis agent from the Claude API to a second platform. The agent depends on message threads, the Messages API feature that stores a conversation on the server for a short time so that each later turn sends only new messages. Here is what to know about availability.

**Possible targets.** Message threads are supported in four places:

- Claude API (where we run today)
- Claude Platform on AWS
- Claude Models on Google Cloud (Anthropic managed)
- Microsoft Foundry

All four carry beta status, so no move takes us out of beta.

**Models.** Switching models does not take us out of beta either. Threads are offered through the Messages API, and that support is beta on every model, including the `claude-sonnet-5-6` that we use now.

**The header.** Keep sending `message-threads-2026-08-12`. It is the single beta header that threads require. Beta headers are how Claude Platform gives access to experimental features and new model capabilities ahead of their arrival in the standard API.

**One platform difference.** Threads accept a single form of compaction at a token threshold: the `compact_20260112` edit with `pause_after_compaction` set to `true` and no `instructions`. That form is available on the Claude API, Claude Platform on AWS and Claude in Microsoft Foundry. Claude Models on Google Cloud (Anthropic managed) is absent from that list even though it supports threads, so check whether the agent relies on this edit before you pick that target.